**Avoiding spawn cost on the first prompt**

Before Claude Code can answer a prompt sent through the TypeScript Agent SDK, its CLI subprocess has to be spawned and has to finish an initialize handshake. That work can be done ahead of time, while no prompt exists yet, so that the prompt later goes straight to a ready process. The handle that holds the ready process and takes the prompt is a `WarmQuery`, and the function that creates it is `startup()` from `@anthropic-ai/claude-agent-sdk`. An application that doesn't yet know the session's folder should call `prewarm()` in its place.

```typescript
import { startup } from "@anthropic-ai/claude-agent-sdk";

const warm = await startup();
for await (const message of warm.query("What files are here?")) {
  console.log(message);
}
```